Six points in a modernization run are reserved for human judgment by Anthropic's Code Modernization plugin for Claude Code. Three come before the build: answering the five preflight questions about the environment, ruling in `review` on extracted business rules that look wrong, and approving the phased plan known as the brief. The other three are accepting a difference that the proof uncovers, signing that proof, and applying the security patch. The plugin decides none of these on the user's behalf.